Marcus is submitting a notebook written by a colleague who has never contributed to the Claude Cookbooks repository (anthropics/claude-cookbooks), and he is unsure how she will get credited. The repository's `add-registry` command, which adds a notebook to `registry.yaml`, handles this in its author check.

The command tells Claude to ask the user for the GitHub username of the notebook's author. Claude then reads `authors.yaml`, the file that stores author details, and checks whether that username exists there as a key. If it does not, Claude asks the user for the author's details, namely a full display name, a website and an avatar, and adds them to `authors.yaml`. The proposed new author entry is shown for review and added after approval.

Marcus supplies his colleague's username rather than his own, because the registry entry's `authors` field uses the username given in this step.